**Key features of `ContextualVectorDB`**

`ContextualVectorDB`, the Python class in the Claude Cookbook guide "Enhancing RAG with Contextual Retrieval" (September 13, 2024) that adds Claude-written context to document chunks during ingestion, has four key features:

- Parallel processing: `ThreadPoolExecutor` contextualizes multiple chunks simultaneously, with a configurable thread count.
- Automatic prompt caching: chunks are processed document-by-document to maximize cache hits.
- Token tracking: cache performance is monitored and cost savings are calculated.
- Persistent storage: embeddings and contextualized metadata are both saved to disk.